**Q: We pin Anthropic's certificates in our service. A teammate says an upcoming cert change only matters for the website, not the API. True?**

No, the Claude API is included. On December 18, 2026, Anthropic announced that the TLS certificates for the Claude API, Claude Console, and claude.ai were changing to P-384 keys. Most clients need no changes, but because you pin the certificates, you should check your pins. Review your TLS versions too. A client or proxy that uses TLS 1.2 without P-384 must enable either TLS 1.3 or P-384 right away. TLS 1.3 is the recommended choice, and Anthropic said the Claude API will require TLS 1.3 in the future.